**Letting Claude discover what a Claude Tag gateway offers**

Claude needs to learn that your gateway is there and what sits behind it. With Anthropic's sample gateway for Claude Tag, the `GET /list-services` route supplies that listing, and an OpenAPI document can do the job too if you name it. Point Claude at the gateway (your service in front of internal systems) with a sentence such as:

```text
Internal APIs are behind https://gateway.example.com. Call GET /list-services there to see what is available.
```

That sentence, or the OpenAPI reference, goes in the scope's custom instructions.